**Q: Exact `platform` string for Anthropic-managed Claude on Google Cloud? Is it `gcp`?**

The value is `"google_cloud"`. It selects Claude Models on Google Cloud (Anthropic managed) in the Anthropic Terraform provider, and two more arguments are required with it, `google_cloud_project` and `workspace_id`:

```hcl
provider "anthropic" {
  platform             = "google_cloud"
  google_cloud_project = "my-project-id"
  workspace_id         = "wrkspc_01AbCdEf23GhIj"
}
```

For `workspace_id`, the ID of the Default Workspace is a valid choice. If you prefer another workspace, create it in the Claude Console, or create it with the `anthropic_workspace` resource. In the second case, that resource belongs in a separate configuration from the one whose provider block uses the ID.